Fixing bugs, turning out polished documents, slides, and spreadsheets, and handling everyday tasks that are well scoped are the areas where Anthropic says one of its Claude 5.5 models is at its strongest. That model is Claude Sonnet 5.5. The qualifier "well-scoped" is part of Anthropic's description of the everyday tasks, so the claim concerns tasks whose boundaries are clearly defined.